# Troubleshooting: an MCP client misses what happened while it was offline

**Symptom.** An agent's host restarts or loses its connection to a Model Context Protocol (MCP) server. Afterward, the agent never reacts to activity from the gap.

## Check 1: Is the client relying on ordinary notifications?

Notifications such as `notifications/resources/updated` reach a client only while its `subscriptions/listen` stream is open. They have no cursor (a stored position in the stream), so changes during a disconnect are lost and the client has no sign that it missed any. The remedy is the MCP Events extension (`io.modelcontextprotocol/events`, in Beta), which offers cursors along with delivery modes that need no live connection.

## Check 2: Is the client saving cursors?

With MCP Events, each event arrives as an occurrence with this shape:

```
{eventId, name, timestamp, data, cursor}
```

The client is supposed to store the cursor after every delivery. If the value did not survive the restart, the client has no position to resume from.

## Check 3: What cursor did the client resubscribe with?

A subscription consists of an event name and arguments, sent through one of the delivery modes that the event type lists. A `null` cursor means "start from now". That is right for a first subscription, but after a restart it passes over everything in the gap. Resubscribe with the stored cursor instead.

## Check 4: Did the server report `truncated: true`?

A server can't always serve from the position that a client asks for. When it can't, it answers with `truncated: true`, which tells the client that events were skipped. A client that ignores this flag will assume its history is complete when it isn't.

Replay is also optional per event type. A server returns `cursor: null` for an event type with no addressable history, and events during a gap then can't be recovered.